As a quick test of whether an old Amazon S3 bucket still works, a developer at a pottery-supply wholesaler plans to pick it for a workspace and see if the save goes through. The bucket's IAM roles were deleted last month.

A successful save would prove nothing here. Under Enterprise Frontier Safeguards (EFS, in beta), a customer-owned bucket shows as **Draining** when no workspace uses it now but one did. In two cases Anthropic skips checking such a bucket before the save: on Claude Platform on AWS, and when the roles have fixed names. The save can then succeed while Anthropic is unable to write to the bucket.

The developer should leave the bucket unselected until its roles are back. If they came from CloudFormation, redeploying the template doesn't restore Anthropic's access, so the Anthropic account team should be contacted before the bucket is selected.